# Runbook: attaching an OAuth-protected server with the MCP connector

**Scope.** These steps cover the MCP connector, which connects the Claude Messages API to remote Model Context Protocol (MCP) servers without an MCP client of your own. It is in beta on the Claude API, Claude Platform on AWS, Claude Models on Google Cloud (Anthropic managed) and Microsoft Foundry, uses the header `mcp-client-2026-11-21`, and is not eligible for zero data retention.

**1. Confirm that the connector fits.** Continue only if the server is remote, accessible by URL, and needed for tools alone. A local server, such as a stdio server, calls for the Anthropic SDK's client-side MCP helpers, which convert MCP types to Claude API types over a connection that you manage. The same goes for MCP prompts, MCP resources, or more control over the connection. Rust services have no such alternative in the SDK: the Rust SDK lacks the helpers and reaches a remote server's tools through `mcp_servers`.

**2. Get a token.** Complete the OAuth flow before calling the API. The Authorization section of the MCP specification (2025-11-25) explains the flow in detail.

**3. Put the token in the server definition.** The field is `authorization_token`, and each server needs a matching `mcp_toolset` in `tools`:

```json
{
  "model": "claude-opus-5-6",
  "max_tokens": 1000,
  "messages": [{"role": "user", "content": "What's blocking the release?"}],
  "mcp_servers": [
    {
      "type": "url",
      "url": "https://example-server.modelcontextprotocol.io/sse",
      "name": "authenticated-server",
      "authorization_token": "YOUR_ACCESS_TOKEN_HERE"
    }
  ],
  "tools": [{"type": "mcp_toolset", "mcp_server_name": "authenticated-server"}]
}
```

**4. Keep it current.** Refresh the token as needed, and send the new value in the same field.